**Passing native Bedrock calls through a gateway for Claude for M365**

An organization whose LLM gateway passes Amazon Bedrock `InvokeModel` requests through in their native form can connect the Claude Office add-ins to it. Complete responses come from `POST /model/{model-id}/invoke`, while streamed ones come from `POST /model/{model-id}/invoke-with-response-stream`, and the gateway has to offer both. The URL given to the add-in must be the gateway's pass-through prefix. The manifest value that selects this mode is the `bedrock` format:

```
gateway_api_format: bedrock
gateway_url: https://litellm.example.com/bedrock
```